**Q: Curious what people actually keep in agent memory on Claude Managed Agents. Is it some per-agent database I have to design a schema for?**

Think text documents. A memory store in Claude Managed Agents (beta) is a collection of text documents optimized for Claude, and it is scoped to the workspace.

What belongs in it is anything the agent will need again in a later session. Four kinds come up typically:

- User preferences, such as a liking for short status updates.
- Project conventions, such as how branches get named.
- Prior mistakes, so the agent has a record of what went wrong before.
- Domain context, such as the vocabulary of your business.